**The `archive` plugin source in Claude Code**

`archive` is a plugin source, meaning a kind of place from which Claude Code installs plugins, and it was added in version 2.1.224. It installs a plugin from a zip file fetched over HTTPS, and neither git nor npm is needed for this. The zip can also be pinned to a SHA-256 hash, though pinning is optional.